**Q: My understanding is that the `daily-production-report` skill in Claude for Manufacturing can work out the best schedule for the whole shop. Is that right?**

No. The skill's reference file, `reschedule-scope.md`, says in bold: "This is not finite-capacity scheduling." The skill's reschedule proposal is a suggested schedule move drafted for a scheduler, and it stops well short of an optimal shop schedule.

The file gives its reasoning. Producing an optimal schedule is a constraint-optimisation problem, and the file argues that a language model asked to do it "will return a plausible-looking schedule that quietly violates constraints". It calls that outcome worse than returning nothing, because a scheduler who accepts the schedule discovers the violation on the floor. At that point the report has caused a problem it was supposed to report.